Apache 2.0 is the license listed for Anthropic's Claude Code plugin that explains @Claude's configuration model and diagnoses why a configured plugin or skill isn't loading. @Claude here means the agent that answers when tagged in a connected chat surface. The plugin carrying this Apache 2.0 license is claude-tag-troubleshoot, kept in the anthropics/claude-tag-plugins repository on GitHub.